Answering questions about a data file with Claude can become both cheaper and more accurate. In one Anthropic test with 25 questions and prompt caching off, the score went from 7 correct to 25 of 25, cost dropped 92%, and latency improved. The change that produced this outcome was handling the data files through code execution.